Some GoHighLevel requests are unrelated to appointments and match none of the other installed skills. Appointment Booking for GoHighLevel, a MakeBox plugin in the Claude marketplace, has a skill for that case, and the skill's description says it always comes before the first tool call. It can read or change the non-appointment parts of GoHighLevel and display all that MakeBox can do in it. This skill is `more-gohighlevel-tools`.